**Q: I'm new to plugin evals. I ran `claude plugin eval` and it looks like my plugin never got loaded for the case. How does Claude Code decide which plugin a case is testing?**

Each eval case has a `plugins` field that lists the plugin directories under test. When you don't set it, Claude Code picks the nearest plugin that encloses the case directory. If that auto-detection misses your plugin, name the directory yourself.

The paths in `plugins` are relative to the case directory. For a case at `evals/my-case/`, going up two levels reaches the plugin's root, which is why the usual fix in `prompt.md` frontmatter looks like this:

```markdown
---
plugins: ["../.."]
---
Summarize the open TODO comments.
```

Plugin evals need Claude Code v2.1.269 or later.